**Q: We host our own sandboxes and are picking between the Claude API, Claude Platform on AWS and Google Cloud for Claude Managed Agents. Does that choice affect memory stores?**

It does. On Claude Platform on AWS, sessions on self-hosted environments can't attach memory stores, and Claude Models on Google Cloud (Anthropic managed) doesn't support memory stores for such sessions either.

Where self-hosted sandboxes can use memory stores (a beta feature for memory that persists across sessions), the mechanism differs from the usual live mount. Your environment worker downloads each attached store into your sandbox before the agent's tools run, then keeps that local copy in sync with the store. The agent still sees a directory and works on it with file tools, so the agent toolset must be enabled.